You don't have to send another message for Claude to use a Model Context Protocol (MCP) server that came online after Claude started working in Claude Code. On Claude's next request within the current turn, Claude Code passes along the names of the newly connected server's tools, which Claude can look up and call from that point. This behavior depends on tool search being enabled, as it is by default.